**What does Jason Clinton actually cover in Anthropic's agentic AI webinar for CISOs?**

Jason Clinton, Deputy CISO (deputy chief information security officer) at Anthropic, explains how he evaluates the capability-versus-risk tradeoff in the webinar "Secure the Advantage: A CISO's Guide to Agentic AI". Anthropic describes that tradeoff as sitting at the center of every decision to approve an agentic AI use case. Clinton breaks it into three questions. First, which agentic capabilities are ready for enterprise deployment? Second, which ones aren't? Third, what controls actually matter when the system being governed can take actions on its own? The session is available on demand and is pitched as a framework that extends past any one product.